Hannah, a researcher debugging a simulation script, changed the effort level in Claude Code while Claude was busy and wants to know whether the work in progress is affected.

The `/effort` command sets the effort level, and Claude Code runs it as soon as it is sent instead of queueing it. The new level applies to the next message she sends.

That rule also gives her a way to start the new level in the turn Claude is already working on. After sending `/effort`, she types a message and presses `Enter` while Claude is running tool calls. Claude Code queues the message and passes it to Claude as soon as those tool calls finish, within the same turn, which starts the new effort level there.